**Preflight checklist: Google Cloud policies for EFS customer-owned storage**

Use this list before you create a Google Cloud Storage bucket for Enterprise Frontier Safeguards (EFS), which is in beta on Claude Platform. The bucket holds a workspace's Sealed Safety Data in your own cloud account. Checking policies is step one of the setup, and creating and testing the bucket is step two. The checks confirm that the setup file can build its resources and give Anthropic access.

**Organization policy constraints**

1. Does `constraints/cloudkms.allowedProtectionLevels` allow `HSM`? The bucket's key has that protection level.
2. Does `constraints/gcp.resourceLocations` allow the region that you plan for the bucket?
3. Does `constraints/storage.softDeletePolicySeconds` allow the value 0?
4. Does `constraints/gcp.restrictCmekCryptoKeyProjects` allow this project?
5. Is the project outside the reach of `constraints/storage.retentionPolicySeconds`? That constraint must not apply to it.

**Network and deny controls**

6. If there is a VPC Service Controls perimeter, does an ingress rule admit Anthropic's accounts to `storage.googleapis.com` from any source?
7. Do IP filtering and IAM deny policies leave Anthropic's accounts untouched?

**Accounts, when domain-restricted sharing is on**

8. Are Anthropic's seven service accounts at `anthropic-storage-us.iam.gserviceaccount.com` allowed?
9. Is your project's Cloud Storage service agent allowed as well? It uses the bucket's key. Its address has the form `service-123456789012@gs-project-accounts.iam.gserviceaccount.com`, where your project's number replaces the digits.

Move on to the bucket once each applicable question has the answer yes.